**Shutting off access to a retired system**

A travel agency is retiring its old booking backend. Marcus, the organization Owner, needs Claude in Slack to stop calling the proxy in front of it, and he wants to know how long leftover access could last.

That proxy is registered as a Claude Tag gateway. On the **Federated agent access** page, Marcus finds its row in the **Gateways** table, clicks **Remove**, and confirms with **Remove gateway**.

Claude stops using the gateway at once. Removal doesn't cancel identity tokens already issued, though. A token issued before the removal stays valid until it expires, within 10 minutes, because tokens expire 10 minutes after they're issued. Marcus notes that window in his shutdown plan.